**`sshTransport` set to `builtin` and `ProxyJump`**

`sshTransport` with the value `builtin` is one way to have Claude Desktop's built-in SSH client make every connection on a device. That client refuses any `ProxyJump` (an SSH jump host setting), including one whose host appears in `sshHostAllowlist`, the list of allowed SSH hosts. On such devices, an administrator who is collecting jump hosts from `ssh -G` output can skip `proxyjump` lines. On all other devices, those lines must not be skipped.